**`BetaRefusalFallbackMiddleware` (Python) removes only `fallback` blocks**

`BetaRefusalFallbackMiddleware` retries refused Claude requests on fallback models in the Python SDK and is in beta. From history it deletes `fallback` blocks, the handover markers, and nothing more. TypeScript and Ruby behave the same way. After a fallback partway through a stream, you leave out that turn's earlier blocks yourself, the kind that C#, Go, and Java drop automatically: thinking blocks, `connector_text`, `tool_use`, and `server_tool_use` with no result before the last `fallback` block. PHP additionally removes unanswered `tool_use` blocks on streaming requests, and the other blocks are yours to omit.